**`mcp_server_errors` and `--forward-subagent-text` in Claude Code 2.1.219**

`mcp_server_errors` was added to the init event of Claude Code's headless stream-json output in version 2.1.219. It lists the `--mcp-config` entries that config validation skipped, and terminal runs print a startup warning. The release made a second stream-json addition, tied to `--forward-subagent-text`. When that flag is set, nested subagents spawned at depth 2 or deeper appear in the output, keyed by the `tool_use` id of the Agent call that spawned them.